If the API fetches tool lists from three MCP servers while handling a request, the response begins with three extra blocks, one per server fetched. A parser that takes `content[0]` would receive the first of them. The fix, shown in Python, is to look for the first block of any other type:

```python
first = next(b for b in response.content if b.type != "mcp_tool_listing")
```

This behavior comes with the `mcp-client-2026-09-15` beta on the Claude API and on Claude Models on Google Cloud (Anthropic managed), and the leading blocks are `mcp_tool_listing` blocks.